Claude is supposed to check open appointment slots at a veterinary clinic by calling tools on the clinic's MCP server, a server that offers tools to Claude. Nothing arrives: the clinic's firewall drops every connection from an address it doesn't know.

Those tool calls leave Anthropic from its fixed outbound IPv4 addresses. "Outbound" is Anthropic's view of them, and for the clinic's network they are incoming traffic. The fix is therefore a rule for incoming connections that allows both ranges:

```text
160.79.104.0/21
153.61.208.0/20
```

The rule is needed only because this firewall restricts connections from Anthropic services such as MCP connectors. A second clinic whose server has no such firewall restriction or IP allowlist doesn't need to change anything. All Anthropic customers share these ranges, so they shouldn't be the server's only access control.